The `axt-verify` tool ships as a single Go binary, with its source open at github.com/anthropics/axt-verify. Anthropic provides it to check the Access Transparency transparency log (beta), the signed, append-only record of an organization's Access Transparency events that is read through the Compliance API. You run the binary on your own infrastructure. It is not the only option: a team can write its own verifier by following Anthropic's documented verification checklist and using a tlog-tiles library that supports ECDSA note keys.